While Claude is controlling a desktop, a webpage or an image on screen may carry instructions of its own. Those instructions can sometimes win out over the developer's, or lead Claude into errors. The advised precaution is to keep sensitive data and actions out of Claude's reach. This hazard is called prompt injection, and anyone deploying the computer use tool should plan for it.